**Decision guide: connector, plugin, project or schedule for sales work in Claude**

Claude has several features for sales work, and each one solves a different problem.

| Your situation | What to use |
|---|---|
| You keep pasting meeting or deal details from one app into another. | A connector |
| You want ready-made help with call prep, call summaries, pipeline reviews or forecasts. | The Sales plugin |
| You attach the same files and repeat the same rules in every chat. | A project |
| You need the same prep on a regular basis. | A saved skill or a schedule |

**Connector.** This gives Claude access to a tool your team already has, such as a calendar, email or CRM. Claude can then search it and act in it.

**Sales plugin.** It supplies skills, each of which is a saved set of instructions for a single task. Once the plugin is added, typing `/` and a skill's name runs that skill in any chat. If your team follows its own process, you can customize the plugin so that the skills follow it too.

**Project.** A project holds the files you reuse and the instructions Claude should apply every time. All chats started inside it draw on both. It fits a territory, a key account, a product line or renewals.

**Saved skill or schedule.** A per-call brief or a weekly pipeline summary can be saved as a skill, or scheduled so that it is ready before your day begins. A new scheduled task may be set to act without asking, so open it and check its approval mode.